**Extending the Claude app to additional Slack workspaces later**

Suppose a Slack admin deployed the Claude app to a few specific workspaces and another workspace now needs it. The deployment can be widened after installation. The change is made from the Slack management workspace, where each workspace that should get the app is switched on individually. The path to that list is **Integrations > Installed apps > Add to more workspaces**.